"Why is this field empty?" Hana, an operations analyst, pulled the configuration of her team's Slack channel and found a null among the settings. She worried that the channel was left unconfigured.

The null is expected in the default mode of Claude Tag's Get Slack Channel endpoint (`GET /v1/organizations/claude_tag/slack_channels/{id}`, a beta organization endpoint of the Claude API). When the query parameter `include_inherited` is `false` or left out, `settings` holds only what the channel itself stores. A null setting in that view means that the channel does not set it and the value is inherited. This mode suits Hana when she wants to know what was configured directly on the channel. To see the value that actually applies, she repeats the request with `include_inherited=true`.